Sofia is writing a script that asks Claude to invent sample requests for testing her prompt. Out of habit she is about to point it at the model that serves her real users, and she pauses to ask whether a different choice suits this step better.

The Claude Academy course "Claude with Google Cloud's Vertex AI" recommends a faster model, such as Haiku, when Claude automatically generates an evaluation dataset, which is the collection of inputs used to test a prompt. The reasoning is about purpose: this step produces test data, not production output. In the course's example, that data consists of short task descriptions, like writing a JSON configuration for an AWS Lambda function. Sofia can use Haiku for her dataset generation call.